**Deleted text still shows up in version history**

That is expected in Claude Managed Agents memory stores (beta). The store owns the memory versions, which are immutable snapshots of each change, so removing a memory keeps them in place and the deleted entry stays auditable. To clear sensitive content from a historical snapshot, apply redact to the version. This Python SDK example deletes `mem` from `store`, then redacts the snapshot identified by `version_id` with `memory_versions.redact()`:

```python
client.beta.memory_stores.memories.delete(
    mem.id,
    memory_store_id=store.id,
)
client.beta.memory_stores.memory_versions.redact(
    version_id,
    memory_store_id=store.id,
)
```